Late on a release day, QA engineer Hana sees `Connection error` next to one of her MCP servers, the external tool providers that Claude Code connects to. She reruns `claude mcp list` several times and considers upgrading, hoping a longer explanation will show up.

It won't. Claude Code adds no failure detail to `Connection error` in any version, so the way to find the cause is to test the server outside Claude Code. Which test applies depends on how the server runs.

For an HTTP server, one hosted at a URL, request that URL:

```bash
curl -I https://mcp.sentry.dev/mcp
```

In PowerShell the command is `curl.exe`.

For a stdio server, one that runs as a local program, run its configured command in the terminal and read the underlying error. For the Playwright server that is:

```bash
npx -y @playwright/mcp@latest
```